**Q: I set `DISABLE_AUTOUPDATER`, so nobody on our build machines can change the Claude Code version, correct?**

To block every update path, use the stricter variable, `DISABLE_UPDATES`. Claude Code 2.1.118, released April 23, 2026, added this environment variable to completely block all update paths, including someone running `claude update` by hand. It is stricter than `DISABLE_AUTOUPDATER`.

If the goal is to hold a machine on one version, manual updates included, `DISABLE_UPDATES` is the one that fits. It was introduced in 2.1.118, so the installed release has to be that version or newer for the variable to be recognized. Check with `claude --version`.